Sometimes the main instructions point to more specialized guidance that the task needs. With `/mnt/uploads/order_form.pdf` attached and the message "Fill out this PDF based on what you know about me", a Skills-supported model like `claude-sonnet-5` first runs `cat /mnt/skills/pdf/SKILL.md` and receives the file's text as a tool result. It then decides to pursue a reference found there, running `cat /mnt/skills/pdf/forms.md`, whose contents come back the same way. Following such references on demand is how Agent Skills load their additional bundled files.